The `budget_tokens` key of an `enabled` thinking object has a floor and a ceiling in Claude's OpenAI SDK compatibility layer. The floor is 1,024; the ceiling is that it must be less than whichever of `max_tokens` or `max_completion_tokens` the request sets. On models that reject `enabled` in the native Claude API, the layer converts the setting to adaptive thinking, and the key is still required but has no effect. A valid Python pairing for Claude Sonnet 4.6, with `client` as an `OpenAI` client pointed at `https://api.anthropic.com/v1/`:

```python
response = client.chat.completions.create(
    model="claude-sonnet-4-6",
    max_tokens=4000,
    messages=[{"role": "user", "content": "Who are you?"}],
    extra_body={"thinking": {"type": "enabled", "budget_tokens": 2000}},
)
```